A procurement manager has an idea for a small assistant that would handle supplier questions. She has no servers of her own and no wish to spend months piecing together and maintaining the systems underneath it.

The Claude Marketplace listing for Tines 3B addresses this under the heading "Build with AI." According to the listing, teams can turn ideas into useful applications, agents and workflows with Claude "without needing to assemble and manage the underlying infrastructure." The reason lies in how the platform splits responsibilities: Claude powers what the team builds, and Tines provides the infrastructure and controls. By the listing's claim, her work would be shaping the idea into an application, agent or workflow in Tines 3B, while the layer beneath it comes from Tines.